Telemetry, error reporting, auto-updates, release notes, `/feedback`, Claude-drafted feedback, PR and MR status badge checks, and availability checks like the one for fast mode all count as nonessential network traffic in Claude Code, and one switch shuts them off together. The cost is that feature-flag fetching stops as well, so Remote Control and every other feature depending on it can't be used. The switch is the environment variable `CLAUDE_CODE_DISABLE_NONESSENTIAL_TRAFFIC`, and any non-empty value activates it.

```json
{
  "env": {
    "CLAUDE_CODE_DISABLE_NONESSENTIAL_TRAFFIC": "1"
  }
}
```